**Investigating app errors and metrics from Claude**

When a developer wants an agent to look into a mobile app's errors, metrics, traces, sessions or events, the agent can query that data with Expo Observe. Issues recorded in Sentry are readable as well. Both kinds of access are grouped as the observability feature of the Expo connector, an entry on the Claude marketplace.